**Reacting to connection and participant changes in an embedded Zoom meeting**

To know whether a meeting embedded with the Zoom Meeting SDK for Web's Component View is 'Connecting', 'Connected', 'Reconnecting' or 'Closed', an app reads `payload.state` from the 'connection-change' event. Changes to participants arrive as 'user-added', 'user-removed' and 'user-updated', the speaker as 'active-speaker', and video state as 'video-active-change'. A handler for any of these is attached with `client.on` and detached with `client.off`, each taking the event name and the handler.

```javascript
client.on('user-added', (payload) => {
  console.log('Users added:', payload);
});

client.on('active-speaker', (payload) => {
  console.log('Active speaker:', payload);
});
```